**Q:** I've seen how the dsar-response skill handles access requests, but I'm curious how its reply to a deletion request is laid out. What does it contain?

**A:** The deletion response template in the dsar-response skill, part of the privacy-legal plugin in Anthropic's claude-for-legal repository, has three main parts. A "What we deleted" table gives the category, the system and the deletion date for each item. A "What we retained and why" table gives the category, the reason and the retained-until date. Its sample rows are transaction records kept under a legal obligation (tax record retention, with the law cited) and backup snapshots that will be deleted on the next rotation. Finally, a statement lists the third-party processors that were instructed to delete the requester's data from their systems.